`destroy = false`, written in the `lifecycle` block of a Terraform `removed` block, ends Terraform's management of a Slack channel and leaves the channel in Claude Tag. The `removed` block goes where the channel's resource block was, and `terraform apply` completes the change:

```hcl
removed {
  from = anthropic_beta_claude_tag_slack_channel.incidents

  lifecycle {
    destroy = false
  }
}
```

If `anthropic_beta_claude_tag_bundle_target` resources attach Claude Tag Bundles to the channel, each needs the same replacement before the apply, or its Bundle is detached. Anthropic's Terraform provider makes these changes through the Claude Tag API, which is in beta and limited to Claude Enterprise organizations.